A film-festival scheduling tool stores every agent event in a table keyed by identifier. Some rows come from the recorded history and some from the live feed, and the events are of many kinds. The developer wants one extraction that handles them all.

Claude Managed Agents session events come in variants, such as agent messages, tool calls and status changes. In the Java SDK, the cross-variant `id` field is read from the raw JSON:

```java
Optional<Map<String, JsonValue>> obj = event._json().orElseThrow().asObject();
String id = obj.orElseThrow().get("id").asStringOrThrow();
```

`event._json().orElseThrow().asObject()` returns an `Optional<Map<String, JsonValue>>`, and the second line pulls out the id string. The same two lines work on past events from `list(session.id()).autoPager()` and on live events from `streamStreaming(session.id())`. `JsonValue` is `com.anthropic.core.JsonValue`.